# Worked example: reading an Inference hooks prompt frame

With Inference hooks, available only on Claude Enterprise, Anthropic sends a JSON prompt frame to the organization's AI security server, which replies with an allow or deny verdict. Here is one such frame:

```json
{
  "type": "prompt",
  "request_id": "req_abc123",
  "tenant_id": "11111111-1111-1111-1111-111111111111",
  "actor": {
    "type": "user",
    "id": "user_01AbCdEfGhIjKlMnOpQrStUv",
    "email_address": "alice@example.com",
    "groups": [{ "name": "Finance" }]
  },
  "source": { "application": "claude-ai", "client": "web" },
  "session_id": "22222222-2222-2222-2222-222222222222",
  "model": "claude-sonnet-4-5",
  "messages": [
    {
      "role": "user",
      "content": [{ "type": "text", "text": "Summarize the attached report." }]
    }
  ],
  "metadata": {}
}
```

**Who asked?** The `actor` object answers this. Its `type` is `"user"`, and its `id` will be identical on this account's later requests. All three of `id`, `email_address`, and `groups` are filled in here, but any of them can arrive as null.

**From where?** Under `source`, `application` names the Claude product (`claude-ai`) and `client` names the kind of app (`web`).

**Which frame and conversation?** The value `req_abc123` in `request_id` identifies this one frame for correlation, and the `webhook-id` header carries the same value. The `session_id` identifies the conversation. It resembles a UUID in this frame, yet it is opaque and shouldn't be parsed. On Claude Code traffic the client asserts it, on a best-effort basis.

**What was said?** The `messages` array holds the transcript up to the current model call, a single user turn in this case.

The remaining fields are `tenant_id` for the organization, `model` for the public model identifier, and the empty `metadata` map. Like `session_id`, both `tenant_id` and `model` may be null in other frames.